A full audit is the condition for deploying any Agent Skill that comes from an untrusted source; without one, the Skill should never be deployed. The reason is what a malicious Skill can do: direct Claude to run arbitrary code, access sensitive files, or transmit data externally. Enterprises should apply to Skill installation the same rigor they apply to installing software on production systems.